After hiring three researchers last week, the director of a policy nonprofit checked the organization's monthly allowance for calling Claude from code and saw the same amount as before. She expected the new hires to raise it.

They will count, but at the next deposit. On a Claude Team plan, the monthly Claude API credits for all seats form one pool, and that pool follows the seat count. It is calculated from the seats on the plan each time credits are deposited, so a seat added after one deposit shows up in the next cycle's credits. To forecast the amount, the director should look at the seats that will be on the plan when the next deposit happens. The pooled balance is capped at $500 a month, so added seats raise it only up to that limit.